Applied to self-hosted Claude Managed Agents, where you host the service in addition to the sandboxes, the self-hosted sandboxes security model changes in two places. First, every task that the model gives to Anthropic becomes yours, including securing the server, hosting memory stores, and detecting unusual usage. Second, the model suggests a separate workspace and environment for each trust boundary, and that suggestion is replaced. Each trust level needs a deployment of its own, meaning one or more servers, their database, and your sandboxes.